**Worked example: how long a federated Claude API token lasts**

With Workload Identity Federation (WIF), a workload trades a JWT from its identity provider (IdP) for a short-lived Anthropic access token. Two bounds set that token's lifetime, and the smaller applies. One is the federation rule's `token_lifetime_seconds`, which defaults to 3,600 seconds. The other is twice the time left on the JWT that was presented. The result has a floor of 60 seconds.

| Rule setting | Time left on JWT | Twice the time left | Token lifetime |
|---|---|---|---|
| 3,600 s | 3,000 s | 6,000 s | 3,600 s |
| 3,600 s | 300 s | 600 s | 600 s |
| 3,600 s | 20 s | 40 s | 60 s |

In the second row the JWT bound decides. That bound exists so that an Anthropic token cannot outlast the upstream identity behind it by more than a small margin. In the third row the floor lifts 40 seconds to 60.

Follow the 600-second token through the Anthropic SDK, which caches it and refreshes in two stages. At 480 seconds after issue, which is expiry minus 120 seconds, the SDK tries an advisory refresh by running a new exchange. Should the token endpoint be unreachable, it carries on with the cached token, which is good for roughly 90 more seconds. At 570 seconds, or expiry minus 30 seconds, the refresh becomes mandatory. An exchange that fails then produces an error, since the cached token is too near expiry to be safe.